Guests at a museum kiosk ask about an exhibit and often wander off before the long answer finishes printing. The developer likes the quality of Claude Opus 4.7 and is willing to pay more for text that arrives sooner.

Fast mode, a research preview, added support for Claude Opus 4.7 on May 12, 2026. It gave significantly faster output token generation at premium pricing. A request needed the `fast-mode-2026-02-01` beta header along with these two fields:

```json
{
  "model": "claude-opus-4-7",
  "speed": "fast"
}
```

Pricing, rate limits, and waitlist access were the same as for Claude Opus 4.6 fast mode. The kiosk developer therefore had to account for the waitlist and the premium price before rolling the change out to the gallery floor.